**Q: Pre-built vs. custom Agent Skills in the Claude API: what separates them?**

The difference is whose expertise the Skill carries. Pre-built Agent Skills come from Anthropic and extend Claude with specialized expertise for tasks such as creating documents, analyzing data and processing files. In the API, these are `pptx`, `xlsx`, `docx` and `pdf`. Custom Skills are ones you build yourself, holding expertise specific to your own domain.

For producing a slide deck or analyzing a spreadsheet, start with the pre-built set. When the task depends on know-how from your field, build a custom Skill. The Agent Skills Cookbook has examples of doing that at https://platform.claude.com/cookbook/skills-notebooks-01-skills-introduction.